# How to test a Claude API integration for thinking prefix check failures

On Claude models with preserved thinking, such as `claude-opus-5-6` and `claude-sonnet-5-6`, a thinking block sent back to the Messages API has to pass the prefix check. It fails when content before it changed after Claude produced it. Testing for this takes two passes.

**Pass 1: make the test fail.** Drive a session through your own code, use prompts that get Claude thinking, and deliberately alter something. Send the header `anthropic-beta: thinking-binding-controls-2026-08-01` with this setting:

```json
{
  "thinking": {
    "type": "adaptive",
    "block_binding": {
      "prefix_mismatch_behavior": "drop_block"
    }
  }
}
```

With `"drop_block"`, the response's `input_transformations` array reports all the invalid blocks instead of halting at the first one.

**Pass 2: run real sessions.** Remove the deliberate change, keep the beta header on each request, and set `prefix_mismatch_behavior` to `"error"`. A change made by your code now produces a 400 error that breaks the build. Cover compaction, tools added late, changed instructions, model switches and resumed sessions, since ordinary turns never exercise that code.

**Read the result narrowly.** A run is clean when it has neither an error nor a `prefix_binding_mismatch` entry. That vouches only for the blocks checked in those sessions. It is no evidence at all when:

- no thinking blocks appeared
- your code strips out all thinking
- the model has no preserved thinking
- the beta header was missing and the model might pass failing blocks along without an error

Reasoning can also vanish without an error, through `"drop_block"`, a batch item, a model switch, a move to another account, or code that returns no thinking. The first four leave an entry when the beta header is sent. The fifth leaves none, so confirm that your requests contain `thinking` blocks.